# Troubleshooting: Claude can't find project files in Chat (Claude Desktop on 3P)

**Symptom.** In a Chat conversation in Claude Desktop on third-party (3P), Claude can't read a project folder, or code that it runs with advanced file analysis (Chat's local code sandbox) can't see the folder.

**Check 1: Is the conversation inside the project?** Folder access exists only for conversations inside a project. Outside one, the sandbox sees no user folders at all.

**Check 2: Was the conversation started after the folder was added?** After adding a folder to the project in Claude Desktop, the user needs to begin a new conversation.

**Check 3: How did the folder get there?** If it came from an import, or was on the project before Chat could read folders, the user must add it again.

**Check 4: Does `allowedWorkspaceFolders` permit it?** Where an administrator has set this list, it also limits which project folders Claude reads.

**Check 5: Was a file-tool rule in force?** The sandbox doesn't see project folders in a conversation that starts while a rule for `"Read"`, `"Grep"`, or `"Glob"` is set in any of these places:

- `disabledBuiltinTools`
- `builtinToolPolicy`, with a value other than `"allow"`
- Claude Code's own managed settings on the device, as a deny or ask rule

**Expected behavior, not a fault.** Writes to a project folder don't work, since Claude can list and read those files but not change them. In the sandbox, the scratch directory is the writable location. Attachments, the conversation's transcript and saved tool results, its memory, and app-bundled reference material are read-only. Other sessions' working directories and transcripts aren't visible there.